Two `category` values of Claude Code's OpenTelemetry `claude_code.safety_event` involve hooks. `"hook"` marks a hook such as `PreToolUse` or `PermissionRequest` as the check, with detail in both `hook_event` and `reason_code`. `"hook_review"` means that a hook blocked the result of a tool call or the end of a turn, and its detail is in `hook_event`, with values such as `"post_tool_use"` or `"stop"`. These categories exist only in events from Claude Code v2.1.307 through v2.1.311, because v2.1.312 and later don't send the event.